# Troubleshooting: wrapped results and object-only errors in FastMCP (Python)

FastMCP is one of the most popular Python SDKs for the Model Context Protocol (MCP). The symptoms below are the ones that MCP proposal SEP-2106 (created 2026-01-06, Final) recorded as evidence of friction from object-only tool schemas.

**Symptom: an error about output schemas.** FastMCP raised this exception, which named the protocol limit outright:

```python
raise ValueError(
    f"Output schemas must represent object types due to MCP spec limitations."
)
```

**Symptom: a value arrives inside `{"result": ...}`.** Issue #2421 reported that this unexpected wrapping confused users. FastMCP had built auto-wrapping: a `_WrappedResult` dataclass wrapped non-object returns, and a custom `x-fastmcp-wrap-result` extension enabled unwrapping on the client side. The SDK and the client both needed matching wrap and unwrap logic.

**Symptom: every tool on a server stops working.** In issue #2455, `$ref` schemas that lacked `type: object` broke all tools on the server.

**Cause.** MCP restricted `outputSchema` to `type: "object"` and typed the tool result's `structuredContent` field, in TypeScript, as `structuredContent?: { [key: string]: unknown };`. A non-object value had no legal place to go.

**What changed in the protocol.** SEP-2106 retyped the field as `structuredContent?: unknown;`. It considered making wrappers like `{ "items": [...] }` mandatory and turned the idea down: they add needless complexity, conflict with common API design patterns, and prevent validating the actual response structure directly, while JSON Schema already handles arrays.

**Caution.** An older client may still reject `structuredContent` that is not an object. Servers that send arrays or primitives MUST also emit a `TextContent` block containing the serialized JSON.